When a new operational record is needed in the AGRI farm-management platform, Claude has a create tool named for that record type. Tasks use `agri_create_tasks` and `agri_create_machine_tasks`. Harvest tags and watering control use `agri_create_harvest_tags` and `agri_create_watering_control`. Goods movements use `agri_create_goods_issues` and `agri_create_goods_receipts`, while purchase orders and invoices use `agri_create_purchase_orders` and `agri_create_invoices`. Application orders and budgets use `agri_create_application_orders` and `agri_create_budgets`. These ten tools belong to the agri-mcp.tcit.cl connector in the Claude marketplace.